Someone who has a Code-with-Claude Makers Cardputer and wants to get it set up can do so with one command instead of a series of separate steps. The hardware in question is the M5Stack Cardputer-Adv, and the command that onboards it is the following:

```
/maker-setup
```

That command comes from a plugin in the Claude marketplace, where it appears under the name CWC Makers.